**The layered Windows architecture for the Zoom SDK in .NET**

A C# program that uses the Zoom SDK on Windows is organized, in the partner-built Zoom plugin's "SDK Wrappers and GUI Integration" guide (part of Anthropic's knowledge-work-plugins repository), into three layers with distinct jobs.

The *application layer* is written in C# with WPF, WinForms or .NET. It owns the UI controls and the business logic, and it works through the managed namespace `ZOOM_SDK_DOTNET_WRAP`.

The *wrapper layer* is written in C++/CLI and is named `zoom_sdk_dotnet_wrap.dll`. It faces two ways. Toward the C# application it meets the managed/unmanaged boundary, and toward the SDK it meets a native C++ interface.

The *native layer* is the Zoom SDK itself, either `videosdk.dll` or `sdk.dll`. The guide notes that it is loaded dynamically, via `sdk_dll_path`.

On disk, the guide's sample layout, `videosdk-windows-dotnet-quickstart`, gathers the SDK's files in `sdk/x64/` and divides them by kind:

| Folder | Contents |
|---|---|
| `sdk/x64/h/` | C++ headers |
| `sdk/x64/lib/` | Static libraries (`.lib`) |
| `sdk/x64/bin/` | Runtime DLLs (`.dll`) |

The `bin/` folder is the one tied to runtime loading. In the guide's WPF example, where `_sdk` is the wrapper's `ZoomSDKManager` instance, the application passes that folder when it initializes the SDK:

```csharp
bool initialized = _sdk.Initialize(@".\sdk\x64\bin");
```